**A handover conversation about an inherited MCP tunnel**

An engineer has taken over an MCP tunnel (Claude Platform, research preview) installed with Anthropic's Helm chart 1.x and programmatic access, in which a setup component authenticates through Workload Identity Federation.

*"Can I upgrade straight away?"* Edit first. Chart 2.0.0 relocated the tunnel ID, so move the `tnl_...` value out of `api.wif.tunnelId`, put it in `tunnel.id`, and delete the old key. In the Claude Console, change the federation rule's scope from `org:manage_tunnels` to `workspace:manage_tunnels`.

*"What if I forget `tunnel.id`?"* That is safe. On a re-run the setup component reuses the ID saved in the `mcp-tunnel` Secret. Setting it explicitly keeps `values.yaml` accurate.

*"Why does `api.wif.tokenFile` have a path in it?"* We get the OIDC token from Vault instead of the projected Kubernetes ServiceAccount token, which is the default. `setup.extraVolumes` and `setup.extraVolumeMounts` mount the file, and the chart sets `ANTHROPIC_IDENTITY_TOKEN_FILE` to that path so the setup component can read it. SPIFFE or a cloud-SDK sidecar would be wired the same way.

*"How do I rotate the tunnel token?"* Raise `tunnel.tokenVersion` in `values.yaml` and add `--set setup.force=true` to `helm upgrade`; the setup component skips upgrades unless forced. Federation means you have no API token to revoke afterward.

*"Does certificate renewal call Anthropic too?"* It doesn't. The cert-renew job works locally, signing a new certificate with the CA kept in the Secret. It makes no API calls and needs nothing beyond the Kubernetes RBAC that the chart grants. The proxy hot-reloads the result from its Secret mount, so leave the Deployment running.